Three questions must be answered before the `cma-sandboxes` Helm chart for Claude Managed Agents (beta) will install. The kind of cluster goes in `platform`, as `gke`, `eks` or `generic`. Off-limits addresses outside the already blocked private ranges, such as the Kubernetes API endpoint, go in `egress.clusterCIDRs`, or `egress.clusterIsPrivate: true` stands in for it in cases that the install guide covers. The Claude API's public address is declared with `egress.cmaServer.public`.

```yaml
platform: eks
egress:
  clusterCIDRs:
    - 203.0.113.10/32
  cmaServer:
    public: true
```

Save these values as `cma-values.yaml`.